A theater ticketing company's developer has watched the same repository request fail with `503` since Monday. The Claude Tag Bundle in question draws on repositories from three GitHub organizations, one of them managed by a separate team.

A `503` from the Claude Tag API, which is in beta for Claude Enterprise organizations only, is usually temporary. When it doesn't clear, the developer should stop retrying and check two causes.

For repository requests, she confirms that no GitHub organization in the Bundle blocks Claude's GitHub App. An IP allowlist is one example of such a block, and all three organizations need checking.

If the request adds a repository, she also asks the Anthropic account team whether the company stores data outside the US, because such an organization gets `503` whenever it adds one. When neither cause applies, she contacts support.